**Who already has Activity Feed access?**

*Quick one: on Claude Platform on AWS, does `ListComplianceActivities` always need its own grant, and can I pin it to a workspace?*

It doesn't always need a separate grant. Managed policies that contain the `List*` wildcard include `ListComplianceActivities`, so principals with such a policy are already authorized for `GET /v1/compliance/activities`. That route reads the Compliance API's Activity Feed, the audit log for the whole organization.

Pinning it to a workspace doesn't work. The action is account-scoped, and a workspace ARN in the statement has no effect. If you write your own IAM policy, allow `aws-external-anthropic:ListComplianceActivities` with `Resource: "*"`.